**`Edit` tool in the TypeScript Agent SDK**

`Edit` performs exact string replacements in files. Its input type is named `FileEditInput`. Three string fields are required: `file_path`, `old_string` and `new_string`. The only optional field is `replace_all`, a boolean.

```typescript
type FileEditInput = {
  file_path: string;
  old_string: string;
  new_string: string;
  replace_all?: boolean;
};
```

The tool name and the type name differ: Claude calls the tool as `Edit`, while TypeScript code refers to its input as `FileEditInput`.